**Briefing for teams managing user profiles on Claude Platform on AWS**

A user profile is the record, identified by a `uprof_` ID, that an organization creates for each end customer. Two parts of managing one need extra care on Claude Platform on AWS, and two general deletion rules apply alongside them.

**Enforcement fields are not dependable here.** An enforcement action is a restriction or ban that Anthropic places on a user profile. On Claude Platform on AWS, a profile can show an open action, or it can report `unrestricted` and an empty `enforcement_actions` while one is open. Don't rely on these fields to report actions.

**The workspace search is wider.** To learn which workspaces have a user profile attached, list your workspaces with the Admin API, read every page, and look for the profile's ID in `user_profile_id`. On Claude Platform on AWS, list the workspaces in each AWS account and region that you use.

**Why the search must be complete.** While a user profile is attached to a workspace that isn't archived, `DELETE /v1/user_profiles/{id}` is refused with a `400`. Archive every such workspace, through the Admin API with admin access or in the Claude Console. Archiving is permanent: all requests through the workspace stop, and its files and batch results can no longer be reached.

**A deleted ID is finished everywhere.** Once the delete succeeds, the user profile endpoints answer `404` for that ID. Inference requests carrying it might still succeed for up to about 10 minutes, after which the platforms that check the ID on every request reject them with a `400`. The rule is the same on every platform: stop sending the deleted ID.